**Q: How do I revoke a Claude iOS widget's access to a connected app or to Claude?**

Open the custom widget (beta on Pro, Max, and Ultra) in Artifacts, tap "···," tap "Permissions," and turn the switch off. For a connected app, also tap "Pause widget and delete data." On the web, open the menu on the widget's title, then "Details," then "Permissions."

On the device you're using, the widget stops immediately. On your other devices, it stops the next time it tries to use the app or Claude, or when you open the Claude app. Afterward it says "Update in Claude." Revoking a connected app also makes the widget lose its saved data.